**Q: My product titles are short and clean, just our SKU codes, and each description is one tidy line. Short is good, so those should pass the catalog refresh in Anthropic's Small Business plugin, right?**

A: They would not. Under the catalog refresh rules of the `seo-ai-visibility` skill, a title passes when it says what the product is in plain terms, is neither a bare SKU nor a keyword pile, and stays under about 70 characters. A code such as `HVAC-FLT-2025-B` is short enough but fails as a bare SKU. A description passes when it runs to at least a few real sentences and answers four questions: what the product is, what it fits, what is included and what makes it different. A single line falls short of that length.